Some channels or individual alerts may need to be left alone, and that takes an explicit exception, because under the claude-tag-oncall plugin Claude picks up alerts in Slack even when nobody has asked about them. The exception is requested in the team's monitoring channel. Claude repeats it back and stores it once the person confirms. The phrase that starts the exchange, followed by a statement of what to leave alone, is:

```
@Claude update the oncall setup
```